**Q: I assumed a Claude task could only browse in the desktop app's own panel. Any way to have it use my actual Chrome?**

Yes. The built-in browser panel in the Claude desktop app is one option, and the Claude in Chrome browser extension is another. With the extension, a task in Claude can work in your own Chrome. This applies whether the task runs in Claude on the web or in the desktop app, so it isn't limited to desktop users.

The same Claude in Chrome extension has a second use: it opens Claude in Chrome right next to the page you're currently on.